**I'm new to Zoom development and trying to understand the iPhone side. When my React Native app uses the Zoom Meeting SDK wrapper, what gets set up natively, and how does it authenticate?**

Two things get initialized by the iOS bridge, the native layer that your React Native calls pass through: `MobileRTC` and the auth service. Authentication goes through `sdkAuth`, which is called with a JWT (JSON Web Token). That description comes from the native bridge notes in the Zoom plugin, a partner-built Claude plugin in the anthropics/knowledge-work-plugins repository. For comparison, the notes say that the Android bridge uses `ZoomSDK.initialize(...)` with `wrapperType = 2`, so the two platforms use different native names at startup.